**`pause_after_compaction`**

`pause_after_compaction` is a field of the `compact_20260112` edit, which enables threshold compaction, a beta Claude API feature that automatically summarizes older context. Setting it to `True` in Python pauses after the compaction step, which lets the application reinsert recent turns word for word after the `compaction` block that holds the summary.

```python
response = client.beta.messages.create(
    betas=["compact-2026-01-12"],
    model="claude-opus-5-6",
    max_tokens=16000,
    messages=messages,
    context_management={
        "edits": [
            {
                "type": "compact_20260112",
                "trigger": {"type": "input_tokens", "value": 100000},
                "pause_after_compaction": True,
            }
        ]
    },
)
```